When an experienced AI user is paired with a beginner, skills grow and a support network forms, which is the case Anthropic makes for peer mentorship programs. Validating competency calls for a different tool, the certification program. Anthropic says certification also shows organizational commitment, on the condition that it is linked to promotion decisions. Both claims are made in Anthropic's Enterprise AI Transformation Guide for Retail, in Step 3, "Scale impact."